Before a budget meeting, a procurement manager asks Andre how many of the company's Claude organizations are claude.ai ones on the Enterprise plan, how many are on the Team plan, and how many belong to Claude Console. Andre has been guessing from names like "Research" and "Ops Sandbox".

The answer is in the `organization_type` field of each organization returned by the Compliance API's `GET /v1/compliance/organizations` endpoint. Three values are defined:

- `claude_enterprise` marks a claude.ai organization on the Enterprise plan.
- `claude_team` marks a claude.ai organization on the Team plan.
- `claude_platform` marks a Claude Console organization.

Andre can group the entries of the `data` array by this field and count each group. He also needs a fourth group: the field is null for an organization of any other kind, and since more values can be added, an unrecognized value belongs with the nulls.